`ClaudeRunnerInitErrorsHigh` is a warning-severity sample Prometheus alert for runners, the processes that execute cloud sessions in a Claude Code self-hosted environment (public beta on Team and Enterprise plans). It signals that sessions are failing before init, with causes such as the checkout hook, git, a token, or a pre-init crash. It fires when a namespace's init errors rise by more than 3 over 10 minutes and that holds for 5 minutes. Tune the threshold for your fleet size.

```yaml
- alert: ClaudeRunnerInitErrorsHigh
  expr: sum by (namespace) (increase(claude_code_self_hosted_runner_session_init_errors_total[10m])) > 3
  for: 5m
  labels: {severity: warning}
```